**How do I see who belongs to a specific group through the Claude API?**

*Question:* I have a group set up and I want a list of the people in it. Is there a compliance call for that, or do I have to work it out some other way?

*Answer:* There is a dedicated call. The Claude API's List Compliance Group Members endpoint is `GET /v1/compliance/groups/{group_id}/members`, and it returns the members of one group. You put the group's ID in place of `{group_id}` and send a GET request to `https://api.anthropic.com`. For a group with the ID `rbac_group_abc123`, the full URL is:

```
https://api.anthropic.com/v1/compliance/groups/rbac_group_abc123/members
```

Each request covers the single group named in the path, so listing the members of three groups takes three separate sets of requests.